A solo developer has three things waiting to go live: a plain HTML portfolio, a Node.js app for a client, and a custom WordPress theme. She wants to know which of them she can publish by asking Claude once.

All three qualify under the Hostinger Connector plugin for Claude Code, which offers one-prompt deployments to Hostinger. The supported kinds are static sites, Node.js apps (which are built on Hostinger), full WordPress site imports, and WordPress plugins and themes. Static and PHP sites on the Agency Plan are covered as well, so the listed support for a PHP site is tied to that plan. For the portfolio she can write "deploy my static site to Hostinger", and Claude picks the right tool or deployment skill.